**When Claude Sonnet 5.5 has a question halfway through a task**

Suppose Claude Sonnet 5.5 is deep in a long tool-calling turn and needs to ask which of two config files to edit, or to show the user a few lines of code word for word. A summarized progress note is not the exact text. The solution is a tool the developer provides for sending the user a message, along with an instruction limiting it to exact content like this. Put that tool in `tools` (C# and Go: `Tools`) from the very first request, which avoids changing the tool list later in the session.